A teammate who belongs to your organization and is signed in with a Claude Team or Enterprise account can still be unable to open a chat artifact you shared. One cause is where the artifact was created: if you made it inside a project, the teammate must have access to that same project too. The condition applies to legacy artifacts, the ones made in a chat and shared through the "Share & copy link" button.